# Self-check: what does each outcome ask you to do?

Each scenario involves a request to `claude-sonnet-5-6` on the Claude API with server-side fallback, the beta (`server-side-fallback-2026-07-01`) that retries a refused request on another model. Decide on the action, then read the answer.

**1. An overload error comes back although `fallbacks` was set. Is the feature broken?**
It is working as designed. Only a safety classifier's refusal triggers a fallback, so overload and rate limit errors are retried by the caller.

**2. The response is a refusal. Which two fields do you open?**
`stop_details` and `usage.iterations`.

**3. In what order do you consider the causes?**
Begin with the likeliest, that a fallback model declined too. Next comes a recommended model that was rate limited or overloaded, then an excluded refusal category, then `"default"` finding no recommended model you can access. The last three concern how the request was made: a message thread that skipped a fallback model, a schema on the request, and a tool call that was streaming.

**4. The refusal names a model in `recommended_model`. Should the prompt be rewritten?**
The signal is about capacity: that model was rate limited or overloaded. Either address the request to that model directly or get its rate limits raised.

**5. The refusal comes with a `fallback_message` entry instead. What now?**
Rephrase the request, because a fallback model ran and refused as well.